The project manager of a small protein engineering group asks for a simple green-or-red verdict on each design's manufacturing risks, so that he can trim the list quickly. The developability checks reference in Binder Gauntlet, Anthropic's skill for designing and checking de novo miniprotein binders (repository anthropics/life-sciences), sets a different rule for Claude: "Report values; compare to reference proteins or controls; do not invent pass/fail cut-offs." What he should expect is therefore the measured numbers for each design, compared with reference proteins or controls. The hydrophobic-surface check shows how this works. The count of free-surface residues sitting in a net-hydrophobic exposed neighbourhood is compared with the same count for the positive control or reference proteins, and no fixed threshold is applied to it.